# Manager Report and ROI Attribution Compared

Two of the ten skills in the Common Room plugin for Claude report on a sales team's work: `manager-report` and `roi-attribution`. The other eight are `account-research`, `contact-research`, `call-prep`, `compose-outreach`, `prospect`, `watchlist`, `contact-actions` and `weekly-prep-brief`. All ten load from ordinary conversation, so the phrasing of a request decides which one runs.

| | `manager-report` | `roi-attribution` |
|---|---|---|
| Sample trigger | "prep me for a 1:1 with [rep]" | "did the [play] lead to pipeline" |
| What it counts | Team totals and per-rep activity counts | Salesforce outcomes, attributed to rep activity by account or contact |
| Stated safeguard | It never scores or ranks reps. | It labels correlation honestly. |
| What becomes a segment | Any list in the report | The attributed accounts |

The manager report describes activity. Beyond the team snapshot, it prepares a manager for a 1:1 with coaching flags, shows which plays the team worked, and reports trends. The plugin's README is explicit that reps are counted but neither scored nor ranked.

ROI attribution links activity to outcomes, and it starts with definitions. Before counting anything, the skill agrees with the user on what pipeline, won and "touched" mean. It also has a prerequisite of its own, since Salesforce opportunities must be mapped into Common Room.

A manager asking "How's my team doing" gets the first skill, and one asking "How much closed-won have we had since [date]" gets the second.